**What can Claude actually do with my Google Calendar? Is it just for looking things up?**

It does more than look things up. With the Google Calendar connector, Claude can answer questions about your meetings, who is attending them, and when you're available. Claude can also act on the calendar: it can add events, change them, delete them, and respond to invitations for you.

Because the connector can write to your calendar, check your approval settings before you start. In some settings, such as the **Auto** permission mode, Claude can make a calendar change without asking you first. If you want to approve each change yourself, review **Permission mode**, the connector's **Tool permissions**, and the approval mode of any scheduled task that uses Google Calendar.